**What to put in the create request when a human must approve calls**

You are about to create an agent whose tool calls need a person's go-ahead. On Amazon Bedrock, where Claude Managed Agents is in beta, that requirement belongs in the create request itself, in two spots. One is the toolset-wide setting, `default_config.permission_policy` (`defaultConfig.permissionPolicy` in Java and PHP, `DefaultConfig.PermissionPolicy` in C# and Go). The other is any per-tool entry in `configs` (`Configs` in C# and Go) that names some other policy, because such an entry takes precedence. Both spots take the same permission policy: `{"type": "always_ask"}`.